**Lab notebook: hill-climbing an invoice extractor, round 3**

*Setup.* I am running `/claude-api hillclimb` from the claude-api skill on the flow `.claude/hillclimb/invoice-extract/`. This round's change shortens the output format, so output tokens should fall. The full viewer, `build-report.mjs`, is on disk.

*10:40.* The eval runner exited. Only now did I rebuild the HTML report, using `bun`, and refresh the status table.

*10:44.* I repeated the spot-checks that the workflow first applies before the loop (Step 0.5), this time on the round 3 row, in both the status table and the viewer's Summary tab. The test is that every metric and perf column is present, plausible and consistent with the change.

| round | test | s/turn | out toks | $/run |
|---|---|---|---|---|
| 2 | 0.74 | 14.1 | 520 | $2.10 |
| 3 | 0.77 | 0.0 | 520 | $0.00 |

*10:46.* Three things fail. Cost reads `$0.00`, latency reads `0.0s`, and output tokens stayed at 520 although the change predicts a drop. Each of these counts as a bug in the eval runner. None of them is a result, so round 3 is not free and not instant. Rows in `results.jsonl` that lack the `usage` or `latency_s` fields behind those columns are classed the same way, so I looked there next and found both fields missing.

*10:55.* The trace check passed: one transcript showed as separate turn cards and not as one text blob. `build-report.mjs <flow> --check`, which flags common trace-format mistakes without rendering, reported nothing. On the lite report I would have verified that a linked trace file is a JSON list of `{role, content}` turns.

*Decision.* The report stays unshared until the runner is fixed.